The command-line tool at a theater ticketing firm manages the uploaded instructions for its seating agent, and it demands a revision argument on every subcommand. Colleagues complain that most subcommands have no use for it.

Those instructions are custom skills for Claude Managed Agents, handled through Claude Platform's Skills API. Its paths use two parameters: `{id}` identifies the skill, and `{version}` identifies one of that skill's versions. Only two operations take both:

```
GET    /v1/skills/{id}/versions/{version}    Get Version
DELETE /v1/skills/{id}/versions/{version}    Delete Version
```

The revision argument should be required for those two subcommands alone. Get Skill, Delete Skill, Create Version and List Versions have `{id}` as their only path parameter. Create Version's path, `/v1/skills/{id}/versions`, stops before any version value. Create Skill and List Skills, both at `/v1/skills`, have no path parameter at all.